**Troubleshooting: errors and empty results from `GET /v1/organizations/analytics/usage`**

This entry covers Get Token Usage By Dimension, the Claude API's beta endpoint for organization token usage.

**Symptom: HTTP 400.** The status alone does not identify the cause, so look in the response body at `error.details.error_code`, which is where the endpoint's specific error code is placed. The endpoint has one code of its own, `cmek_key_disabled`, and it arrives with status 400. A 400 is also the answer for organizations with HIPAA readiness enabled, which cannot use the endpoint, and for a parent organization whose child organizations all have HIPAA readiness enabled.

**Symptom: a different error status.** The endpoint can return any of the Claude API's general HTTP errors in addition to `cmek_key_disabled`. Confirm the credential too: the call requires an API key with the `read:analytics` scope, or an Admin API key.

**Symptom: status 200 with no rows.** A successful body is a JSON object with `data`, `data_refreshed_at`, `has_more` and `next_page` at the top level. `data` lists the usage rows, and `data_refreshed_at` gives the timestamp of the export that the response was served from. When no export yet covers any part of the requested range, `data_refreshed_at` is null and `data` is empty.

**Symptom: HTTP 410 while paging.** `next_page` is an opaque cursor, sent back as the `page` parameter with the other parameters unchanged whenever `has_more` is true. A cursor can expire after the underlying data refreshes. Restart pagination from the first page.